Anthropic's table of published key fingerprints outranks the API as the test of a signing key for the Access Transparency log (beta). A key absent from the table is not legitimate, even when the Compliance API's `GET /v1/compliance/transparency_log/keys` returns it. The table lives outside the API, where the serving path cannot alter it. Use it to check a key you hold locally, whether you saved it from an earlier `GET /keys` response or your tooling pins it.